A parent volunteer receives a link to a bake-sale sign-up tracker built as a Claude artifact. She types a note into it, thinking it's for herself, then hears from another parent who has read it.

Some Claude artifacts save information that everyone who opens them can see, such as the items in a shared tracker. This is called shared storage, and it's why her note was visible to others. Before entering sensitive information into an artifact, she should check whether it uses shared storage.

The sender matters as well. Shared artifacts should be opened only when they come from trusted people, and someone else's artifact deserves the same treatment as a file from an unknown sender. Had the link come from a stranger rather than the bake-sale organizer, she should have left it unopened.